**`destination_url` in a replacement fetch tool**

`destination_url` is the field in which your MCP fetch tool returns a page's final address, inside the tool's structured content. It matters in Claude Desktop on third-party (3P) when Web Fetch is routed through your own MCP server with `replacesBuiltinTools` and a deny or ask rule names a site, for example:

```
WebFetch(domain:example.com)
```

With such a rule in place, every fetch fails unless your tool returns `destination_url`.